Localhost URL impersonation is an attack that Client ID Metadata Documents (JSON metadata hosted at an HTTPS client_id URL) cannot prevent on their own, as Model Context Protocol (MCP) proposal SEP-991 (created 2025-07-07) warns. The attacker provides the legitimate client's metadata URL as the client_id, binds to the same localhost port that client uses, and intercepts the authorization code when the user approves. Detection is difficult: the server sees the correct metadata document, and the user sees the correct client name. SEP-991 is Final and preserved as a historical record.